**Telling the model about an S3 folder or file**

When a Claude Managed Agents session on Amazon Bedrock (beta) receives S3 content, the caller can explain that content to the model in the Create Session request. Up to 1024 characters may cover what the folder or file contains, and up to 4096 characters may cover how the agent should work with it. The model receives both texts as context, and either can be left out. The first goes in `description` and the second in `instructions`, on an `s3_mount` or an `s3_object` resource.

```json
{
  "description": "Customer survey responses",
  "instructions": "Group the answers by theme."
}
```